**Looking for sample code for your own Managed Agents server**

You need a sample for a feature on a self-hosted Claude Managed Agents server. Start by setting the server's address and the server API key in a terminal, shown here for the quickstart stack from the directory holding `.env`:

```bash
export ANTHROPIC_BASE_URL=http://127.0.0.1:8400
export ANTHROPIC_API_KEY=$(grep '^CMA_SERVER__API_KEY=' .env | cut -d= -f2)
```

SDK and CLI samples run there call your server. A cURL sample needs `$ANTHROPIC_BASE_URL` swapped in for `https://api.anthropic.com`. Check whether the feature requires a server setting or an edited sample. The samples, along with the core concepts, come from the hosted service's Managed Agents guides.